Residents of a small town get a weekly council digest in which each summary lists the agenda URL Claude requested. The generator zips requests and results together by their order within one response, and some entries come out with a blank URL.

Order is the wrong key on the Claude API. A `server_tool_use` block records a call to a tool that Anthropic runs, such as `web_fetch`, and its result block points back to it with `tool_use_id`. When Claude calls that tool in parallel with a client tool, like the digest's own archive search, the call is in the first response and the result arrives in a later one. The `server_tool_use` block is not repeated there.

Store each `server_tool_use` block by its `id` (prefix `srvtoolu_`) across the whole exchange, then look it up using the result block's `tool_use_id`.